**Telling requested compaction from automatic compaction**

Claude Code compacts a conversation when the user types `/compact`, when the conversation grows to the auto-compact window, or through idle compaction. A hook that should run only after the first kind sets its matcher to `manual`, while one meant for the other two sets it to `auto`. These values belong to the PostCompact event, which fires after compaction, and they mirror the matchers of PreCompact, which fires before it.